Screenshots are how Priyanka, a developer on a ferry operator's IT team, currently checks Claude's setup. The team's handbook lists the values they agreed on, she has no administrator login, and so she asks a colleague to capture each settings screen and compares the images by eye.

The Compliance API's effective organization settings endpoint replaces that routine. It lets you attest that retention windows, content redaction, single sign-on enforcement, the IP allowlist, and session-duration controls match a documented baseline, and administrator Console access isn't needed. Priyanka needs a Compliance Access Key with the `read:compliance_org_data` scope, then calls `GET /v1/compliance/organizations/{org_uuid}/settings` for each organization linked under the parent organization. Her script compares rows such as `data_retention_periods`, `content_redaction_enabled`, and `ip_allowlist_ip_ranges` with the handbook. The values are the enforced ones. A row that's absent means the organization's administrators can't control that setting, not that it is off.